Platform coverage for turning off thinking, where Claude answers with no up-front reasoning, is stable across the Claude API, Amazon Bedrock, Amazon Bedrock (bedrock-runtime), Claude Platform on AWS, Claude Models on Google Cloud (both Anthropic managed and Google managed) and Microsoft Foundry. One rule holds on every one of them. Claude Sonnet 5.5 uses the `thinking.type` value `between_tools`, while Claude Haiku 5.5 and Claude Opus 5 use `disabled`. In each case effort must be `high` or lower.